**Q: Which guideline files does the internal-comms example skill point Claude to, and what is each for?**

The internal-comms skill, shown on Anthropic's Agent Skills page as an example for writing internal communications, names four files in its `examples/` directory. Its SKILL.md instruction file lists them like this:

```
- `examples/3p-updates.md` - For Progress/Plans/Problems team updates
- `examples/company-newsletter.md` - For company-wide newsletters
- `examples/faq-answers.md` - For answering frequently asked questions
- `examples/general-comms.md` - For anything else that doesn't explicitly match one of the above
```

Three files serve a specific type: 3P team updates, company-wide newsletters and answers to frequently asked questions. The fourth, `examples/general-comms.md`, is for anything that doesn't explicitly match the others. Claude is told to load the appropriate file after identifying the communication type from the request.